**Q: My understanding is that the growth drivers in an initiating-coverage report need numbers attached and can't be purely narrative. Have I got that right?**

Yes. Phase C (Financial Analysis) of Task 5, the report assembly step of the initiating-coverage skill in Anthropic's financial-services repository, tells Claude to write a Key Growth Drivers section of 800-1,200 words, and the workflow labels it new writing.

The section covers 3-5 key drivers, written with specific quantified opportunities. Timelines and milestones are to be included, and the text has to reference specific data from the financial model, which is the Excel workbook produced in Task 2 of the same skill.